A warehouse-robotics team runs many machines on its private network, but only one small subnet hosts MCP servers. The developers want the tunnel's proxy to connect to that subnet alone.

The proxy for MCP tunnels on Claude Platform (research preview) has a field for this: `upstream.allowed_ips`. It lists the IPv4 CIDR ranges or single addresses that the proxy is allowed to connect to. When unset, it defaults to the RFC1918 private ranges. Setting it to a range such as `10.20.0.0/24`, or to the individual server addresses, narrows the proxy's reach to those hosts.

A second field, `upstream.disable_ip_validation`, turns upstream IP validation off entirely and defaults to `false`. The two settings are mutually exclusive, so a configuration uses one or the other. The robotics team sets `upstream.allowed_ips` and leaves validation enabled.